**Q: Listing workspaces in the Claude Tag API gives me something like `slws_011CZk...`, which doesn't look like a Slack ID. Where's the real one? And do I need a pagination loop?**

The `slws_` value is the API's own `id` for the `slack_workspace` object. Slack's ID, such as `T01ABCD2EFG`, is nested at `workspace.slack.workspace_id`. In Python:

```python
import anthropic

client = anthropic.Anthropic()  # key read from ANTHROPIC_API_KEY

slack_ids = [
    workspace.slack.workspace_id
    for workspace in client.beta.organization.claude_tag.slack_workspaces.list()
]
print(slack_ids)
```

No manual paging is required, since iterating the result pulls further pages as they're needed. Use an Enterprise Admin API key with the `read:claude_tag` scope. The Claude Tag API, which manages Claude's settings in Slack, is in beta and limited to Claude Enterprise organizations.